Some Claude Code subagents take everything they need from the prompt Claude writes when delegating, so the user, project and local CLAUDE.md files add nothing for them. From Claude Code v2.1.271 on, `omitClaudeMd: true` in the frontmatter leaves those three out at startup. Two limits apply. Managed policy files are loaded anyway, unless the subagent is a managed subagent, one deployed by organization administrators. The setting also does nothing when `--agent` or the `agent` setting makes the agent the main session agent.